An end customer of a platform on Amazon Bedrock might stop being able to use the models covered by Enterprise Frontier Safeguards (EFS) when two conditions hold together: nobody has responded to the possible-misuse reports raised for that customer, and Anthropic has been unable to reach the platform. The platform's Anthropic account team is the channel for requesting that access be returned. The reports in question are called Safety Cases.